Structured outputs complexity limits are measured per request, not per schema, on Claude Mythos Preview and Claude models numbered 5.5 or lower. The counts from all strict schemas in one request are added together. As a result, modest tools can use up a limit as a group: with four strict tools carrying six optional parameters apiece, the total is 24, which is the optional parameter limit, although none of the tools looks complex alone.